ktfmt, palantir-java-format and detekt are the linting and formatting tools of the anthropics/anthropic-sdk-java repository. The first, ktfmt, formats Kotlin code; palantir-java-format formats Java code; and detekt performs static analysis. Contributors to the Anthropic SDK for Java use one script to lint and another to format:

```sh
$ ./scripts/lint
```

```sh
$ ./scripts/format
```